Oleksandr's MCP server takes a while to start. He has Claude Code call it automatically in two places, before shell commands and when notifications appear, and he wonders what each call does if the server is still connecting.

With `mcp_tool` hooks, which call a tool on a configured MCP server, Claude Code's behavior depends on the kind of event. Where a hook can block or change the result, as on `PreToolUse` or `Stop`, Claude Code waits for the connecting server before calling the tool. That wait lasts at most `MCP_TIMEOUT` and stays within the hook's own `timeout`, the number of seconds before the hook is canceled. On observational events, such as `Notification` or `SessionEnd`, Claude Code doesn't wait.

His pre-command check therefore gets time for the server to come up, within both limits, while his notification hook gets none.